Session transcripts in the Claude Managed Agents beta stay stored until you delete them, as sessions are stateful resources. On retention terms, the product is classed as not eligible for ZDR, short for zero data retention. One arrangement falls outside that classification: Managed Agents that are self-hosted and covered by Legacy ZDR.